**Q: Estate work is where I lose the most time, because the wills, trusts and tax returns all live in different places. Does Claude for Financial Advisors have anything for that?**

A: Yes. Among the connectors in Claude for Financial Advisors, which give Claude access to the tools advisors rely on, the relevant one is Wealth.com. It gives Claude a structured view of each client's estate and tax picture. That view includes trust and will summaries, tax return insights and the full balance sheet. Anthropic's stated aim for the Wealth.com connector is that advisors can begin planning from an organized summary of the available information instead of from documents spread across multiple systems.